`installedUpdateEnforcementEnabled` ("Restart to apply installed updates") is a boolean Claude Desktop managed-configuration key, available since version 3.6556.1. When auto-updates are blocked with `disableAutoUpdates`, it makes Claude restart itself to apply a newer version that was installed while the app was open. Claude may stay closed afterward. Unset, the restart is off in third-party (3P) deployments. Elsewhere an unset key follows Anthropic's rollout, and `false` keeps the restart off.